**Adding a drop shadow to an MCP App in Claude**

When part of an interactive interface inside a Claude conversation needs a drop shadow, the developer of that MCP App can pick one of four ready-made values from the host client. They arrive as CSS custom properties, together with the color, typography, radius, and border width variables. The four options are named `shadow-hairline`, `shadow-sm`, `shadow-md`, and `shadow-lg`, and the family is called the shadow tokens.